**"Lay the groundwork" in AI Fluency for Scientists (beta)**

"Lay the groundwork" is a part of the Claude Academy course AI Fluency for Scientists (beta). It advises making a plan before giving an AI your work. The plan covers how you will collaborate with the AI and what data you feel comfortable sharing with it. Learners finish with an understanding of different approaches to collaborating with AI, plus rules for what they want to share.